The practice-setting question in the litigation-legal plugin's cold-start-interview skill (GitHub repository anthropics/claude-for-legal) reads "Which best describes where you're practicing?" It has nine options: solo practitioner, small firm (2–10), midsize firm, large firm / Am Law, in-house (a company legal department), government, legal aid, clinic, and other. The answer refines the escalation and supervision language in the practice profile, the CLAUDE.md file that the interview writes. For "other", the skill asks for a one-sentence description and picks the closest branch.